**Building a user input message with the TypeScript Agent SDK**

To represent user input in the TypeScript Agent SDK (`@anthropic-ai/claude-agent-sdk`), an object needs only `type: "user"`, a `message` typed as the Anthropic SDK's `MessageParam`, and a `parent_tool_use_id` of type `string | null`. Eleven more fields are optional: `uuid`, `session_id`, `agent_id`, `pasted_content`, `isSynthetic`, `shouldQuery`, `client_composed`, `tool_use_result`, `priority`, `origin` and `inline_pastes`. The type that describes this object is `SDKUserMessage`. A minimal value looks like this:

```typescript
const message: SDKUserMessage = {
  type: "user",
  message: { role: "user", content: "Hello" },
  parent_tool_use_id: null,
};
```